**Two lifetimes: the sandbox and the volume**

A session in self-hosted Claude Managed Agents on Kubernetes or Docker Compose depends on two resources with different lifetimes. The sandbox is where the agent runs its commands. The volume holds the agent's files. Each session has its own volume at `/workspace`, the agent's working directory.

*The sandbox is short-lived.* It stops when its session goes idle. On Docker Compose, the `.env` variable `CMA_SANDBOX_MAX_IDLE` determines how long a sandbox stays up after a turn, and its default is 1 minute. A busy sandbox has a ceiling as well. On both platforms it is stopped after about 1 hour, even if a turn is in progress, and no setting raises or removes that ceiling. The turn carries on in a new sandbox, and your client receives no event that marks the change.

*The volume outlasts it.* When a sandbox stops because the session is idle, the session's next sandbox finds the same files in `/workspace`. How long the volume itself survives depends on the platform. On Kubernetes, it stays until the session ends or passes an idle limit that you set. On Docker Compose, `CMA_SANDBOX_WORKSPACE_KEEP` in `.env` sets how long an idle session holds on to its volume, written in days or hours:

```
CMA_SANDBOX_WORKSPACE_KEEP=12h
```

A value such as `30d` uses days instead.

The two Docker Compose variables are easy to confuse because both concern idle time. `CMA_SANDBOX_MAX_IDLE` governs the running sandbox, `CMA_SANDBOX_WORKSPACE_KEEP` governs the stored files, and neither one affects the 1-hour limit.